Late one night, a poet named Idris accepts an AI suggestion for a single line break and then cannot decide whether to submit the poem under his name. He has been handling the doubt by shelving anything AI came near.

The Creative Value Lens lesson in Claude Academy's AI Fluency for Creative Work course addresses his situation directly. One of its stated goals is to help creators better answer the authenticity question: "if AI touched it, is it still mine?" The lesson approaches the question by naming three kinds of value in creative work (Creative Expression, Human Connection, and Distinctiveness) and by describing authenticity as two things, the decisions in the work itself and what the audience perceives. Idris can watch the lesson's 10-minute video, then examine which decisions in the poem he made and how readers would perceive it.